**Slimming down records in a beekeeping journal**

Hobby beekeepers describe their hive inspections to an app, and Claude suggests what to check next. The app's developer wants smaller database rows and is going through saved Claude API responses, deleting whatever looks like clutter. Some of it belongs to the blocks that come back when thinking is enabled.

Those blocks come in two kinds, thinking blocks and redacted thinking blocks. Summaries and signatures are both documented parts of how they work in a response, specified together with how the blocks stream and how they are sent back to the Claude API.

So the order of work changes. The developer first reads the rules on summaries and on signatures for thinking blocks and redacted thinking blocks, then the rules for sending blocks back, and decides what the table stores only after that. Appearance alone is no basis for the cleanup.